**Worked example: a flyer and a landing page in Claude Design**

Suppose a marketer needs a flyer and a matching landing page, and uses Claude Design, Anthropic's product for creating designs with Claude.

**1. Open a project.** She could ask for a design in any conversation with Claude (Claude Code counts as one), start from the Artifacts tab, or go to claude.ai/design.

**2. Bring in the company's components.** She pulls in the design system with this command, so that whatever she builds in Claude Design starts from existing components:

```
/design-sync
```

**3. Adjust the drafts by hand.** The Claude Design editor gives her direct, fine-grained control over every element. With its layout controls she drags the headline, resizes an image, and aligns two buttons. Anthropic credits hundreds of stability fixes with making this editor hold up under real use.

**4. Finish the flyer.** She can export it, choosing among PDF, PowerPoint, and HTML. She can also send it through a connector; the list includes Adobe, Base44, Canva, Gamma, Lovable, Miro, Replit, Vercel, and Wix. Adobe says its Adobe for creativity connector takes flyers, social posts, presentations and more from draft to done in Adobe Express.

**5. Build the landing page.** When the design is ready to become software, she hands it to Claude Code, which picks up from the existing work instead of starting over from a screenshot. Adobe describes another route for marketers: Adobe Experience Manager and Adobe Journey Optimizer can turn a Claude Design idea into a personalized, on-brand website or email campaign ready to deliver to customers.